An engineering manager named Tomás has one free afternoon on his team's calendar and wants everyone to learn the harder parts of the Model Context Protocol (MCP), the standard that connects language models like Claude to external tools and data. He needs to know whether a course will fit the slot, whether it checks understanding, and whether participants get something to show for finishing.

Claude Academy's "Model Context Protocol: Advanced topics" answers all three questions. The course has 11 lessons and takes about 1.5 hours, so it fits within the afternoon. It includes 1 quiz, and it awards a completion badge. Tomás can block roughly an hour and a half, have the team work through the 11 lessons on sampling, notifications, roots and transports, and then have each person take the quiz.